Halfway through replacing a secret, a developer at a tea importer is called into a meeting. On return, she sees that the version number in the Compose file is bumped and her identity variables are exported, and she wonders what is left before Claude's connection to the stock-level MCP server uses the new value.

Three commands remain. For an MCP tunnel on Claude Platform (research preview) running under Docker Compose with programmatic access, once `--token-version` is incremented and the Workload Identity Federation variables are set, rotation finishes inside `mcp-tunnel/`:

```bash
docker compose run --rm setup

export TUNNEL_TOKEN=$(sudo cat data/tunnel-token)
docker compose up -d cloudflared
```

The first line re-runs the setup component. The second loads the token from `data/tunnel-token` into the host environment. The third restarts cloudflared, the container that reads `TUNNEL_TOKEN`.